A coordinator in Claude Managed Agents (beta), the agent that delegates work within a session, can hand tasks to separately stored agents or to duplicates of itself. For duplicates, add `{type: "self"}` to its roster. For a stored agent there are two notations: the short one is just the ID as a string, for example `"agent_abc123"`, and the long one is an object shaped `{type: "agent", id, version?}` that can carry a version number. Each of these three forms is a valid item of `subagents.predefined_agents` in the `multiagent_20261001` block.